# Changing the certificate option of an MCP tunnel in Claude Enterprise

An MCP tunnel in Claude Enterprise is served by one or more installs, each deployed with Helm or Docker Compose. Each install uses a certificate option, which decides where its server certificate comes from: the setup component can issue it, or you can issue it from your own certificate authority (CA).

Switching to a different option is done by replacement. You bring up a second install that uses the new certificate option, and the original install is then removed. The second install is built by following the Helm setup or the Docker Compose setup from start to end, treating it as another install of an existing tunnel. During that setup you select the new option and, on Helm, apply any replica count you chose to stay within the tunnel's client limit.

The period in which both installs are connected has two properties that shape planning. First, the old install and the new one both count toward the tunnel limits. Second, any request can arrive at either of them, so the new install can be serving traffic while the old one is still up.

In the normal sequence, the first install stays in place until the second one has passed the tool call test on the setup page. Only then do you move added hosts and remove the original. The exception is a specific CA situation that calls for removing the first install early, before the second is set up.

One precondition applies before any of this begins. If a CA replacement is under way on the tunnel, complete it first, and start the certificate option change afterward.